**Tracing which report answered which part of a comparison**

An equity analyst asks comparison questions across two annual filings, then rereads both PDFs to work out which one supplied each claim. LlamaIndex's `SubQuestionQueryEngine` (Python) fits this job, because it breaks a question into simpler sub-questions and answers each one separately. In the Claude Cookbook notebook "SubQuestionQueryEngine" (published March 1, 2024, LLM set to `claude-opus-5-5`), "Compare the investments made by Uber and Lyft" produced four sub-questions. Every sub-answer was logged with the name of the tool behind it, either `[uber_10k] A:` or `[lyft_10k] A:`. Those labels match the names given in `ToolMetadata`:

```python
from llama_index.core.query_engine import SubQuestionQueryEngine
from llama_index.core.tools import QueryEngineTool, ToolMetadata

# lyft_engine and uber_engine: a query engine over each company's 10-K index
query_engine_tools = [
    QueryEngineTool(
        query_engine=lyft_engine,
        metadata=ToolMetadata(
            name="lyft_10k", description="Provides information about Lyft financials for year 2021"
        ),
    ),
    QueryEngineTool(
        query_engine=uber_engine,
        metadata=ToolMetadata(
            name="uber_10k", description="Provides information about Uber financials for year 2021"
        ),
    ),
]
sub_question_query_engine = SubQuestionQueryEngine.from_defaults(
    query_engine_tools=query_engine_tools
)
response = await sub_question_query_engine.aquery("Compare the investments made by Uber and Lyft")
```